Code with Claude, Anthropic's series of developer events, had three events announced for livestreaming: San Francisco on May 6, London on 19 May, and Tokyo on 10 June. Watching required registering for access, and Anthropic said it would send details to registrants closer to the event. Livestream access carries no charge.